An office manager who is not a lawyer tells Claude that the company's annual report went in and asks to have it logged, but gets a question back first. This is the consequential-action gate in the update mode of the entity-compliance skill, part of the corporate-legal plugin (anthropics/claude-for-legal). Before directing or confirming a filing, the skill has Claude read `## Who's using this` in this file:

```
~/.claude/plugins/config/claude-for-legal/corporate-legal/CLAUDE.md
```

If the role there is Non-lawyer, Claude asks whether the filing was reviewed with an attorney or a qualified registered agent. It does not record a new `last_filed` date, the tracker's record of when a filing was last made, without an explicit yes. The gate is narrow: tracker reads, deadline reports and "what's due soon" output do not require it, so he can check deadlines freely.